**Q: Once messages start arriving over Zoom RTMS, how do I tell audio from video from transcript? Is there a field for it?**

In the Zoom plugin's example code there is: `message.type`. The plugin, found in Anthropic's knowledge-work-plugins repository, shows a client for Zoom RTMS (Realtime Media Streams) that parses each WebSocket message as JSON and then runs a switch on that field. Messages of type `'audio'`, `'video'` and `'transcript'` each go to their own handler function.

```javascript
ws.on('message', (data) => {
  const message = JSON.parse(data);
  handleRTMSMessage(message);
});

function handleRTMSMessage(message) {
  switch (message.type) {
    case 'audio':
      processAudio(message);
      break;
    case 'video':
      processVideo(message);
      break;
    case 'transcript':
      processTranscript(message);
      break;
  }
}
```